Benchmark tests specific to the use case are the first step in deciding whether to upgrade or change Claude models, and a good evaluation set is the most important part of the process. After creating the tests, run them with the application's actual prompts and data. Next, compare models on accuracy of responses, response quality, and handling of edge cases. The final step is to weigh performance and cost tradeoffs.